`srt-proxy`, which runs the Anthropic Sandbox Runtime HTTP proxy with no sandboxed child, has a deadline for stalled traffic inside a TLS-terminated tunnel. It applies when a request is not all in, when a request is held back, or when the client leaves a response. In those cases the proxy closes the tunnel 300 to 360 seconds after anything last moved. A request that has arrived whole is treated differently and may wait for its response.